A security engineer reviewing the legal team's tools asks what happens when text supplied by an outside party lands in a spreadsheet that a colleague then opens.

The risk is formula injection, in which text placed in a cell is interpreted as a formula. The entity-compliance skill in Anthropic's claude-for-legal corporate-legal plugin tells Claude to neutralize it before writing any cell in Excel, Sheets or CSV output.

The skill's reasoning is that counterparty-sourced text is attacker-controlled. Its examples are contract quotes, party names, registered agent data and CLM exports. According to the skill, a cell starting with `=`, `+`, `-`, `@` or certain whitespace characters, such as a tab or line break, will be interpreted as a formula or break the row structure. The defense it prescribes is to prefix such text with a single quote so that it is displayed and not executed.